Halfway through a long debugging conversation with Claude in Slack, an on-call engineer named Sana realizes the answer is in monitoring data that Claude can't reach. Her admin adds a Datadog API key for Claude, and Sana wonders whether she must abandon the thread and explain everything again.

She can stay. In Claude Tag, that key is a connector, a credential of Claude's own for acting in a tool from Slack channels. A connector that uses a key or token works in a thread that started before the connector was added. New threads pick up new connectors on their own.

Plugins behave differently. Adding or removing plugins and skills applies to new threads only, and a running thread keeps the set it began with. If the admin also added a Datadog plugin, with directions on which endpoints answer which questions, Sana needs a fresh thread to get it.